`measurement-document` is the Allotrope Simple Model (ASM) location for direct instrument readings, which the Field Classification Guide calls the "ground truth" data. The guide, a reference file of the instrument-data-to-allotrope skill in Anthropic's bio-research plugin, places a value there if it is a direct reading that wasn't computed from other values in the analysis. Its fields include `absorbance`, `fluorescence`, `total-cell-count`, `peak-area`, `retention-time`, `cycle-threshold-result` (the Ct value) and `mass-concentration` (a measured concentration).